Thinking titles vary from block to block. These beta status lines, streamed by the Claude Messages API when `thinking.display` is `"titles"`, can appear several times in one thinking block or not at all. Their wording, number and language can also change. Two practices follow for an application. It shows its own indicator until a title arrives, and it displays titles without ever parsing them.